After months of signing in to the Claude Console through Google, an indie game developer named Rafael decides that he wants to rely on the emailed link alone. Anyone who has previously authenticated with "Continue with Google" can revoke that access and unlink the Google account from the Console. There are three steps. Rafael locates "Claude by Anthropic" in the list and clicks on it. He then clicks "See details." Last, he clicks the "Stop using Sign in with Google" button. From then on he uses only the emailed login link: he enters his address on the Claude Console login page, clicks "Continue with email," and uses the link that arrives.